Output is step 7, the last step in the workflow of the sox-testing skill, part of the finance plugin in Anthropic's knowledge-work-plugins repository. It tells Claude to provide six items: a control matrix for the selected area; sample selections with methodology documentation; testing workpaper templates with pre-populated test steps; a results documentation template; a deficiency evaluation framework, if exceptions are identified; and suggested remediation actions for any noted deficiencies. All workpapers and assessments should be reviewed by qualified financial professionals before use in audit documentation.